**Q: We're moving to Claude on Amazon Bedrock. Do I lose prompt caching and structured outputs?**

You keep both. Claude in Amazon Bedrock serves Claude on the `bedrock-mantle` endpoint through the Messages API at `/anthropic/v1/messages`, with the same Messages API shape as the Claude API. On that endpoint, the supported features include prompt caching, thinking, citations and structured outputs. Resumable Messages is supported too, though it is in beta.

For any other feature you depend on, look it up in Anthropic's Features overview and read the Availability section on the feature's own page. That section refers to `bedrock-mantle` simply as Amazon Bedrock.